On LinkedIn, 1,300 characters is the sweet spot before the "see more" cutoff, according to Anthropic's marketing plugin, which also holds that personal stories and lessons do well on that network when written in a professional but human voice with paragraph breaks. Twitter/X calls for something tighter: punchy posts, strong first words, threads when a narrative runs long, and engagement with replies. Both sets of platform advice appear in the plugin's `content-creation` skill.